**Exit 2 on `Stop`, `SubagentStop`, `TeammateIdle`, and task hooks**

`Stop`, `SubagentStop`, `TeammateIdle`, `TaskCompleted`, and `TaskCreated` are Claude Code hook events that exit code 2 can block:

* `Stop`: Claude is prevented from stopping, and the conversation continues.
* `SubagentStop`: the subagent is prevented from stopping.
* `TeammateIdle`: the teammate doesn't go idle and continues working.
* `TaskCompleted`: the task isn't marked as completed.
* `TaskCreated`: the task creation is rolled back.